**Running a packaged routine on demand**

Priya runs a newsletter, and her drafting agent is built on the Claude Agent SDK. It loads a plugin named `my-plugin`, a local package of extra functionality that contains a skill called `greet`. On most days she is happy to leave the choice of when to use it to Claude. For the welcome email, she wants to request that routine by name.

Plugin skills work both ways. A skill is a capability that Claude invokes autonomously when it is relevant, so Priya usually does nothing. A plugin skill can also be invoked directly with the form `/plugin-name:skill-name`, sent as the prompt. With the Python Agent SDK:

```python
import asyncio
from claude_agent_sdk import query, ClaudeAgentOptions


async def main():
    async for message in query(
        prompt="/my-plugin:greet",
        options=ClaudeAgentOptions(
            plugins=[{"type": "local", "path": "./my-plugin"}]
        ),
    ):
        pass


asyncio.run(main())
```